Whenever Anika needs current release notes for a library, she looks them up in her browser and pastes them into her terminal session, because the assistant can't look things up online. Her employer uses Amazon Bedrock.

The missing capability is web search in the Claude Code CLI. It depends on a server-side capability that not every provider exposes, and it is unavailable on Amazon Bedrock, including the Mantle endpoint. Web search is available with a Claude subscription, the Anthropic Console, Claude Platform on AWS, Google Cloud (Anthropic managed), and Microsoft Foundry. Google Cloud (Google managed) offers it only for Opus 4, Sonnet 4, Haiku 4.5, and later models. If Anika's company wants to keep buying through AWS, Claude Platform on AWS (purchased through AWS Marketplace, calling the Anthropic API, set with `CLAUDE_CODE_USE_ANTHROPIC_AWS`) is the AWS route that has web search.